Banks, oil and gas companies and media companies each have a valuation multiple associated with their industry. A bank is compared on price to book value, written P/B. An oil and gas company is measured by enterprise value (EV) against production, EV/Production, and a media company by enterprise value against subscribers, EV/Subscriber. These three appear as the sector-specific multiples in `valuation-methodologies.md`, the reference file of the initiating-coverage skill in Anthropic's equity-research plugin on GitHub (anthropics/financial-services).